`api_key_id` identifies the API key behind usage in reports from the legacy Usage and Cost API for Claude Console organizations. It is `null` for API usage that comes from playground in the Claude Console, and for usage from the legacy Anthropic Workbench that preceded playground. That traffic isn't associated with an API key, so the field stays `null` even when the report is grouped by this dimension.